**Q: OpenShell sandbox quickstart: how to verify the key is in `.env` without showing it?**

Count the matching lines instead of reading the file. In the NVIDIA OpenShell self-hosted sandbox quickstart for Claude Managed Agents (`anthropics/claude-quickstarts`), the check is:

```sh
grep -c '^ANTHROPIC_ENVIRONMENT_KEY=.' .env    # 1
```

The command prints a count and never the environment key itself. A `1` means the key is set. A `0` means the `ANTHROPIC_ENVIRONMENT_KEY=` line is still commented out or has nothing after the equals sign. In that case `./start.sh`, the script that starts the sandbox side, would stop with `set ANTHROPIC_ENVIRONMENT_KEY in .env and uncomment the line`. Uncomment the line, paste the key, and run the count again.